Wedding guests log in to an RSVP site with their Claude accounts, but the couple's guest list shows blank names and blank addresses. The developer's request sent only `openid` in `scope`, and a test that looks for a returned random value fails as well.

With signing in with Claude, a Beta Service, the authorization request decides whether three ID token claims appear:

* `email`, the address on the account, needs the `email` scope.
* `name`, the account's full name, needs the `profile` scope, and the account must have a name.
* `nonce` echoes the value that the app sent, and is absent if it sent none.

The site should request `openid email profile` and include a random `nonce` of up to 512 characters, then check it in the sign-in's ID token. It still needs a fallback for guests whose account has no name.